**I assumed a task budget only covers tokens Claude writes. Tool output is input, so it's free as far as the countdown goes, right?**

That assumption is wrong. With task budgets on the Claude API (beta header `task-budgets-2026-03-13`), the `task_budget` in `output_config` is an advisory token allowance for the full agentic loop, and tool results are charged to it. When your client appends a fresh `tool_result` block to the history it resends, Claude is seeing those tokens for the first time, so they are deducted together with whatever Claude generates in that request. As an example, a request that brings in 2,800 tokens of `npm audit` output and then has Claude spend 4,000 tokens on thinking and another tool call takes 6,800 tokens off the countdown. The older, resent messages add nothing.